**Get Service Account: required credential**

Get Service Account, the beta Claude API endpoint at `GET /v1/organizations/service_accounts/{service_account_id}`, has a strict authentication rule. The caller must present an OAuth access token, and that token must have the `org:admin` scope. Admin API keys are not accepted by this endpoint. The rule applies whenever a caller retrieves a service account, the named non-human identity that an organization refers to by an ID beginning with `svac_`.